Pavel freelances for several clients. Tonight he has three chores in three repositories, one of which he has never cloned, and he has to shut down his laptop in twenty minutes.

Claude Code cloud sessions fit every part of that. A cloud session runs in a cloud VM from a fresh clone of the repository and keeps running after the laptop closes, so shutting down before the task finishes is fine. It needs no local setup, it works on a repo he hasn't cloned, and multiple tasks can run in parallel. Remote Control, which keeps Claude running on the local machine, wouldn't work here because it needs the computer to stay on. Pavel should remember that cloud sessions depend on GitHub and reach only what has been pushed to each repo.